**Q: The dollar amounts my developers see in Claude Code are higher than what we actually pay under our contract. Is something broken?**

Nothing is broken. Out of the box, Claude Code prices every cost figure it displays at list price. If your organization negotiated different rates, the numbers in the `/usage` command, the status line and OpenTelemetry metrics will disagree with your invoice.

The fix is `modelPricing`, a managed setting (one that an administrator deploys for the organization) holding your own rates. Claude Code then calculates its figures from those rates. You need Claude Code v2.1.242 or later for it. Keep in mind that it adjusts the reporting alone: the amount Anthropic charges you stays exactly the same.